Comprehensive, well-cited answers drawn from four places are what Anthropic's Claude for Work webinar page says Claude can now deliver. Three of those places belong to the user's Google account: mail, calendar and documents. The fourth is the web. The features that make this cross-source searching possible, in Anthropic's description, are Research and the Google Workspace integration, the two capabilities named in the webinar's title.